**While testing my agent I want to approve or reject its tool calls by hand. I assumed I'd have to build a small UI for that. True?**

Anthropic's `ant` CLI already has one. The command `ant beta:sessions connect` is an interactive session viewer for Claude Platform: it has keybindings, and it shows a prompt where you allow or deny tool calls. As its name indicates, it sits under the CLI's `beta:sessions` commands.

Adding the `--web` flag provides a local viewer. That viewer has its own rules for its URL and for its lifetime, so read them on the command's page on platform.claude.com before relying on a viewer link. The same page lists the keybindings for the interactive viewer.